**Q: I'm new to this and building a support bot in Python. It reads our help center and looks up orders. What should its environment be allowed to reach?**

If your application runs the order lookup, one host is enough. Create a Claude Managed Agents (beta) cloud environment with `limited` networking and list the help center, which the agent reads with the `web_fetch` tool. In the Python SDK, with `client` as your API client:

```python
environment = client.beta.environments.create(
    name="support-agent",
    config={
        "type": "cloud",
        "networking": {
            "type": "limited",
            "allowed_hosts": ["help.example.com"],
        },
    },
)
```

Replace `help.example.com` with your help center's host. The order lookup adds nothing to `allowed_hosts`, because a lookup that your own application performs needs no host in the environment.